Jurisdiction, classification, restrictive covenants and background check compliance are the four items to be examined before an offer goes out, and any finding that matches an entry in the jurisdiction-specific escalation table is to be flagged. These are the top-level instructions that `/hiring-review` gives Claude. The skill reviews offer letters and ships in the employment-legal plugin of Anthropic's claude-for-legal GitHub repository.